A developer inspecting a Claude Managed Agents session may come across consultation threads, along with deliveries that are either plaintext or redacted. Both belong to the same feature, which lets the session turn to another model for input while a turn is still in progress. Its name is the advisor, and an agent has it when `advisor: {type: "enabled", model}` appears under `multiagent`. Code written around advisor consultations should allow for the redacted form as well as the plaintext one.